After a client is repointed from OpenAI to the Claude API, a rate limiter that sizes its queue from response headers finds both ceilings missing under their old names. Anthropic's OpenAI SDK compatibility layer sends neither `x-ratelimit-limit-requests` nor `x-ratelimit-limit-tokens`. The values are still present, in headers whose names lack the word `limit-` in the middle. To fix the limiter, read the request ceiling from `x-ratelimit-requests` and the token ceiling from `x-ratelimit-tokens`.